Daniel runs the help desk at an insurance brokerage that uses Claude on an Enterprise plan. The Primary Owner has announced that Anthropic's emails to staff will be stopped, and Daniel is bracing for tickets from brokers who can't get into Claude because their sign-in links no longer arrive.

Those tickets shouldn't come from this change. The setting involved, **Email updates from Anthropic**, governs the emails that help members get more from Claude, including new features, tips, and occasional offers. When it is off, those stop, but members still receive transactional notices. These include account, security, billing, and legal emails, as well as sign-in links.

Daniel can tell brokers that sign-in links and security notices continue with the setting off. Members are not notified when the setting changes, so a short note from the help desk is a way to let them know what stops and what continues.